**Getting PermissionDeniedError on my first Claude Sonnet 5 call in Bedrock. Fix?**

Anthropic's Python SDK raises `PermissionDeniedError` when AWS refuses a request to Claude in Amazon Bedrock with status 403: your credentials aren't allowed to make that request. Try these in order:

1. Run `aws sso login`, since your sign-in may have expired, then rerun your script.
2. Have your admin check the role's permissions (for bedrock-mantle, the `AmazonBedrockMantleInferenceAccess` policy and the AWS Marketplace permissions) and that the account has a payment method for AWS Marketplace purchases.
3. If this is the account's first call to the model, wait 2 minutes after the permissions are in place, then retry. The model subscription can take up to 2 minutes to complete, and calls may be refused until it finishes.